**Guessing the `Of*` field from the struct name keeps failing**

*I figured each union field was "Of" plus the struct name minus "Param". That works for web search but not for bash. What are the real pairs?*

The guess fits web search and code execution, while bash and text editor name the field and the struct differently. In the Anthropic Go SDK, these four Anthropic-defined tools are declared as follows:

```go
Tools: []anthropic.ToolUnionParam{
    {OfWebSearchTool20260318: &anthropic.WebSearchTool20260318Param{}},
    {OfBashTool20250124: &anthropic.ToolBash20250124Param{}},
    {OfTextEditor20250728: &anthropic.ToolTextEditor20250728Param{}},
    {OfCodeExecutionTool20260120: &anthropic.CodeExecutionTool20260120Param{}},
},
```

`OfBashTool20250124` takes `ToolBash20250124Param`, with the two words swapped. `OfTextEditor20250728` takes `ToolTextEditor20250728Param`, where only the struct starts with `Tool`. Web search and code execution run on the server, but your application must handle the `tool_use` blocks for bash and text editor itself.